**Recovering an unresponsive Claude Code after turning on telemetry**

If enabling telemetry leaves Claude Code unresponsive, one remedy to try is removing and reinstalling the global npm package:

```bash
npm uninstall -g @anthropic-ai/claude-code
npm install -g @anthropic-ai/claude-code
```

Next, the cache and config can be cleared by deleting their directory:

```bash
rm -rf ~/.config/claude-code/
```

The last step is a restart of Claude Code on a fresh configuration. These suggestions are made by the Claude Code Troubleshooting Guide, the file `troubleshooting.md` in `anthropics/claude-code-monitoring-guide` on GitHub.